Splitting a variance by price/volume or by rate/mix, working with materiality thresholds, generating a narrative and building waterfall charts are the topics of the `variance-analysis` skill in the Finance & Accounting plugin published by Anthropic. Formats for three statements (the income statement, the balance sheet and the cash flow statement), together with presentation under GAAP, the generally accepted accounting principles, and flux analysis methodology, belong to the plugin's `financial-statements` skill.